**When intent warrants its own repository**

Intent that spans many repos is the only case for which a dedicated intent repo is suggested. Intent here is what gets recorded in `intent.md` at the plan stage; in the most advanced plan-stage setup that Anthropic's December 2026 article "The path to an AI-native SDLC" describes, that file is merged into the feature branch of the git repository for Claude Code to reference. The suggestion about a separate repo, along with its limit, comes from Anthropic's AI-native SDLC playbook.